**`reply_mode`: the channel's value or `null`**

`reply_mode` is a reply mode object describing how Claude takes part in a Slack channel; claude.ai shows it as **How Claude participates**. Of the six settings in the Claude Tag API (in beta for Claude Enterprise organizations), it alone looks no further than the channel, and it's `null` if the channel stores nothing. Sending `null` for it is also a special case, governed by the reply mode's own rules rather than the general clear-and-inherit rule.